**Decision guide: which part of the Claude Marketplace fits a customer's need**

Anthropic's Claude Marketplace gives customers three things to do: add connectors and plugins, buy agents and products, and scale with service partners. Matching a need to one of the three shows where to look.

**If the team wants a connector or plugin:** start with that category. When Anthropic announced the marketplace on September 23, 2026, more than 2,000 were available. The names Anthropic gave as examples were Atlassian, Google, Microsoft, Notion and Salesforce.

**If the team wants software that is powered by Claude:** look at agents and products. Anthropic named CrowdStrike, Cursor, Harvey, Legora, Lovable and Snowflake as examples of companies selling there. The payment arrangement is the notable feature of this category. A customer can use a portion of its committed Anthropic spend, meaning the spending it has committed to Anthropic, to pay for this software. Anthropic's wording is "a portion" of the commitment.

**If the organization wants help with strategy or deployment:** turn to service partners. These are consulting partners and system integrators drawn from the Claude Partner Network, with Accenture, Boston Consulting Group and Deloitte given as examples. Customers connect with them to build an AI strategy and to roll Claude out across the organization.

In short, a connector or plugin is added, an agent or product is bought, and a service partner is a firm the customer connects with. The company names in each category are examples from the launch announcement, not complete lists.